**Why can't I remove our finance lead from a workspace in the Claude Console? She never uses it.**

Check her organization role. On Claude Platform, organization billing members and organization admins cannot be removed from workspaces while they hold those roles.

Both roles come with inherited access. Organization billing members automatically receive Workspace Billing access to all workspaces, which lets them view workspace billing information. Organization admins automatically receive Workspace Admin access to all workspaces. If your finance lead has the organization billing role, she stays in the workspace for as long as she holds that role, whether or not she uses it.